**If I edit an Eraser diagram through Claude, it only lives in the chat, right? I assume I have to copy it over to Eraser afterwards.**

No, that assumption is mistaken. The Eraser listing in the Claude marketplace states: "All changes are saved to your Eraser account and accessible from the app." The listing describes Claude as working on diagrams, documents and files in your Eraser workspace, so an edit made from Claude is stored in your Eraser account. By the listing's account, you can then open the Eraser app and reach the changed diagram there. The statement covers all changes, so it applies to documents and files as well as diagrams.